Fast mode interacts with client-side fallback in a way that can break a retry. Client-side fallback is the beta Claude SDK middleware that resends a refused Messages API request to the next model on your list. It sends the original request, so `speed: "fast"` goes along with it. When the fallback model doesn't have fast mode, that retry can fail. Removing the `speed: "fast"` setting from the retry avoids the problem.